**Why a tool vanished, or a restriction did not take effect**

Two surprises can follow a change to an agent's tools in Claude Managed Agents (beta). A developer who sends only the modified toolset entry finds that a custom tool such as `lookup_order` is gone, because anything left out is dropped. A developer who disables `bash` finds that sessions created earlier still have it. Both results come from how an agent update works: it swaps out the entire `tools` array, and only sessions started afterward receive it.